**Does tool calling in the Claude API add latency? My task is tiny.**

Yes, each tool call adds at least one extra round trip. With a client-executed tool, meaning one your application runs, Claude asks for the operation, your code executes it, you report the result in a new request, and only then does Claude continue. On a lightweight task, that overhead can be larger than the work being done. If the time spent calling a tool would dominate an otherwise trivial response, tool use is a poor fit, and your tiny task is a candidate for skipping it.